Dana wrote a skill that formats her team's weekly report and uploaded it to Claude at her company, which is on the Enterprise plan. It came back marked **Blocked**. Suspecting a glitch, she uploaded the identical files a second time and saw the same mark.

The block comes from Claude's skill and plugin security scanning, which keeps a skill or plugin that fails its scan from being used. Uploading the same files again gives the same result, so repeating the upload won't help. Dana should read the reason in the banner, change the skill's files to address it, and then upload again. For her report skill, that might mean removing a step that sends the report to an outside service. A blocked plugin is fixed the same way.